**Q: Why does `get_forecast` in the Rust MCP weather server hit the network twice, and how much does it return?**

The first request only finds out where the forecast lives. In the Model Context Protocol (MCP) tutorial's Rust server (revision 2026-07-28, `rmcp` crate), `get_forecast` calls `{NWS_API_BASE}/points/{latitude},{longitude}`, where `NWS_API_BASE` is the weather service's base URL. It reads the forecast URL from `points_data.properties.forecast` and then requests that URL.

Only the next 5 periods are kept, through `.take(5)`. The tool returns them as text and as a structured `Forecast`:

```rust
let text = forecast
    .periods
    .iter()
    .map(format_period)
    .collect::<Vec<_>>()
    .join("\n---\n");

dual_channel_result(text, &forecast)
```

`format_period` turns one period into text. `dual_channel_result` is the server's helper that builds a `CallToolResult` with the text in `content` and the JSON in `structured_content`.